**Q: We're not a hardware company. I read about Anthropic's work with Diode Computers and figured that kind of partnership only makes sense for electronics. True?**

No. Anthropic said in its December 12, 2025 article that the partnership with Diode Computers, which aimed to improve Claude at generating circuit board reference designs, can be replicated with any company in any domain or industry. The condition it attaches is that Claude is deployed in an agentic manner on tasks with clear success and failure criteria. Anthropic singles out tasks and workflows that require deep subject matter expertise and domain-specific processes, tools and workflows as "great candidates for closer collaboration." The article invited interested companies to fill out a form.